**Repeating a customer's approval without unlinking**

Some changes to a Claude Platform OAuth app (beta), such as turning on **Offline access** after customers have linked, need a customer to repeat the approval from their first linking. The developer reuses the customer's existing user profile and leaves the customer linked beforehand. In Linked billing, this step is called "approve again." Other changes, such as replacing the operator service account that bills customers, call for a different procedure with case-by-case steps. That one is named "link again," and its cases are in the guide "Link a customer again."